**Shift report: three refusal tickets and how each was closed**

These illustrative tickets come from a support team whose product calls `claude-opus-5-6` through the Claude API with server-side fallback, which retries a refused request on another model. A refusal is a response with `stop_reason` set to `refusal`.

**Ticket 1: "Fallback is on, so why was I refused?"** The engineer went through the likely causes in order of frequency: every model declined; server-side fallback excludes the category; `"default"` routing has no recommended model; the fallback model couldn't run; the request skipped fallback. She read the cause from the response. The category explains two of those five. Some categories are excluded and are never retried by server-side fallback. Some categories have no recommended model when the setting is `"default"`. This product uses `"default"`, and the category had no recommended model. Because the category allowed a retry, she sent the request to another model herself.

**Ticket 2: "Nothing in this chat works now."** One turn had been declined, and it remained in the conversation, so the same model refused every later turn. The choices were to delete the turn, rephrase it, or continue on a model that had answered the retry. The customer rephrased it. Had this been a message thread, the fix would have been to start another thread.

**Ticket 3: "I reworded it and got declined again."** With rewording exhausted, the engineer contacted Anthropic support through https://support.claude.com/en/articles/9015913-how-to-get-support and supplied the request ID.